So that an advisor, or anyone reviewing an alternative-investments brief, can check a figure against the platform that gave it, a returned citation has to remain tied to its own number. It appears next to the figure or as a numbered note below the table, with the platform name, citation id and page intact, which tells a reader which system to check and where. Only the document's name may be shortened. Moving a citation to a different figure or dropping it is ruled out by /alts-brief, a skill in Anthropic's Claude for Financial Advisors plugin.